An expired `CLAUDE_CODE_OAUTH_TOKEN` combined with HTTP 400 answers to renewal requests makes turns fail in a Claude Code self-hosted environment (public beta, Team and Enterprise plans). Requests continue as long as the session's process lives, ending either in `The server renewed this session's access to the model` or, once the process exits, in a failure like `The session process exited with code 1`. In the runner's log this state reads `the server has refused to renew the inference_token`, and the session displays `The server has refused to renew this session's access to the model`.